`cma-server-admin bootstrap` prints the three settings that let a worker from Anthropic's hosted Managed Agents service serve a self-hosted Claude Managed Agents server:

```text
export ANTHROPIC_BASE_URL='http://127.0.0.1:8400'
export ANTHROPIC_ENVIRONMENT_ID='env_...'
export ANTHROPIC_ENVIRONMENT_KEY='sk-ant-oat01-...'
```

Hand these values to the process that polls for work, and start it with `histchars`, `HISTFILE`, and `INPUTRC` set. The migration also requires the production changes, such as one container per session that holds the work item's secret, and a check of every session's image against the requirements for a custom sandbox image. The workers themselves don't need replacing.